**Comparing the two gates of `supplier-quote-request`**

In the Claude for Manufacturing plugin, the `supplier-quote-request` skill normally builds a quote package and lists whatever is missing. A revision mismatch and restricted data are the only two findings that block instead, and the skill's reference file states that a user cannot turn either into a warning by insisting.

| | Revision mismatch | Restricted data |
|---|---|---|
| Where the harm lands | With a supplier who built to the wrong print | With the plant, as compliance exposure |
| Action ruled out | Sending both revisions for the supplier to work out | Assessing whether the supplier is eligible |
| Reason given | Bids are not comparable, and the supplier sees unreliable configuration control while pricing | Eligibility is a compliance determination |
| Who answers | Document control, in the skill's sample report | A named owner at the plant |

The tempting shortcut differs between the two. With conflicting revisions, passing both along appears helpful, yet it yields bids that cannot be set side by side and reveals a weakness to a party that is deciding what to charge. With controlled technical data, the skill tells Claude not to judge whether a supplier may receive it, and limits the job to noticing, stopping and routing the matter to its owner.

Timing is spelled out for restricted data. That gate closes before assembly, not before sending, because gathering restricted geometry into a package one click from an email already weakens the control.

Both gates contrast with an ordinary gap such as a missing lead-time requirement. That omission produces a worse bid, which is visible immediately, so it goes on the missing-items list for the user's decision. The two blocking conditions stay hidden until much later and hurt someone away from the original mistake.